# Side by side: one parameter with and without strict tool use

Suppose a reservation function takes `passengers: int` and is exposed as a tool to claude-sonnet-5-6 through the Claude API. The table compares what that function can receive when the tool definition lacks or includes `strict: true`.

| | Without strict mode | With `strict: true` and stop reason `tool_use` |
|---|---|---|
| Value of `passengers` | Might be `"two"` or `"2"` | `2` |
| Types | Might be incompatible with the function | Match the schema |
| Required fields | Might be omitted | Present, as the schema requires |

The left column is where broken functions and runtime errors come from. The right column reflects what strict tool use is for: it enforces JSON Schema compliance on tool inputs by validating the parameters, so the function is called with correctly typed arguments.

A need for type-safe function calls, as in this reservation tool, is one reason to choose strict mode. The others are a need to validate tool parameters, a complex tool with nested properties, and an agentic workflow.

The choice is open across several model families. Among Sonnet models, strict tool use works with claude-sonnet-5-6, claude-sonnet-5-5, claude-sonnet-5 and claude-sonnet-4-6. The supported Haiku models are claude-haiku-5-5 and claude-haiku-4-5-20251001. Seven Opus models support it: claude-opus-4-5-20251101, claude-opus-4-6, claude-opus-4-7, claude-opus-4-8, claude-opus-5, claude-opus-5-5 and claude-opus-5-6.